**I administer our firewall and need API access to the IP allowlist of our Claude Enterprise organization. What exactly do I put in the request ticket, and who receives it?**

Address it to your organization's primary owner and ask for an Enterprise Admin API key. The primary owner creates it in claude.ai, inside the organization whose list you want to manage. Name that organization in the ticket, because the key reaches only that organization's list.

Then state the scope. For the IP allowlist Admin API (beta), the key needs one of these:

| Goal | Scope |
| --- | --- |
| Read and replace the list | `write:ip_allowlist` |
| Read the list | `read:ip_allowlist` or `read:org_audit` |

If you will be pushing firewall range changes into Claude, `write:ip_allowlist` is the one to request.